Seeing who attested to a security control through the Compliance API depends on the scopes of the key. A key with `read:org_audit` qualifies, and so does a key that pairs `read:compliance_org_data` with `read:compliance_user_data`. Calling the Security posture results endpoint with `read:compliance_user_data` as the sole scope fails with a 403. Only the two qualifying scope arrangements cause the response to populate the `attested_by` object on an attestation.